**Deleted an environment, got 204 instead of 200. Did it work?**

A 204 is the status this call returns, so it worked. In Claude Managed Agents (beta), the DeleteEnvironment operation deletes an environment and responds with HTTP 204:

```
DELETE /v1/environments/{environment_id}
anthropic-beta: managed-agents-2026-04-01
```

If your client checks for exactly 200, change it to treat 204 as success for this request. SDK users call `client.beta.environments.delete` in Python or TypeScript, or `client.Beta.Environments.Delete` in Go. Deleting is a separate operation from archiving, which uses `POST /v1/environments/{environment_id}/archive` and makes the environment read-only.